Claude Platform sets a deadline on unrecovered data after an Enterprise Frontier Safeguards (EFS, beta) customer-owned Amazon S3 bucket fails. About 72 hours after Sealed Safety Data was sent, Anthropic deletes any of it that it hasn't recovered. The clock starts at the sending time, not at the moment you spot the problem. Claude Platform on AWS can allow less time than that, so customers there should inform their Anthropic account team the moment they notice the failure.